Kubernetes clusters that have images preloaded on their nodes can end up with sandboxes that fail to start after self-hosted Claude Managed Agents is upgraded from 0.16.0 or earlier. To avoid that, go through each of your sandbox values files, for example `cma-values.yaml`, and give `image.pullPolicy` the value `IfNotPresent`.